A choice made while working in one folder used to become the default for the whole machine in Claude Desktop's Code sessions. Version v1.26832.0 (2026-08-06) ended that and limited the choice to the folder in which it was made. The choice that received this per-folder scope was the permission mode.